Dana leads customer success at a logistics software company. Each quarter she opens three spreadsheets, squints at login counts, rereads old call notes, and guesses which customers might leave before they sign again. The guessing takes days, and her reasoning is hard to repeat.

A renewal risk audit in Claude Cowork fits this job. Cowork goes through every account renewing in the quarter and scores each one on three things: product usage, customer sentiment, and open executive commitments. Claude Academy lists the audit as a Sales use case that takes 15 minutes.

Dana gathers her renewal files in one working folder, connects her CRM and call tools under Customize → Connectors, and asks Cowork to rate each renewing account red, yellow, or green and to explain the signal behind each score.